**Going by the name, devextreme-datasource only covers DataSource itself, not the stores. True?**

Not true. The devextreme-datasource skill, part of the Dx Devextreme plugin made by DevExpress for the Claude marketplace, helps developers configure the DevExtreme data layer, and that includes the stores. Five parts of the data layer are named for this skill: DataSource, ArrayStore, LocalStore, ODataStore and CustomStore. Configuring an ODataStore or a CustomStore is therefore as much within the skill's scope as configuring DataSource. The skill works across Angular, React, Vue, jQuery and ASP.NET Core Controls.